Who can read a file after it has been uploaded for use with Claude? Anyone holding an API key for the same workspace can. Suppose a support chatbot and an internal reporting script use different keys but share a workspace: the script can access what the chatbot's users uploaded. Ending a conversation or session doesn't change this, since uploads aren't scoped to conversations, sessions or end users. In the Claude Files API, isolation happens at the workspace level.